**Pointing a rename request at the right group**

Dmitri, a junior developer at a logistics firm, wrote a helper that relabels permission groups in the company's Claude Enterprise organization. His first draft built the URL from the group's current label, "Warehouse Ops", and he wondered whether the space needed escaping.

The label doesn't belong in the URL. The Claude API's beta Update RBAC Group endpoint takes one path parameter, `rbac_group_id`, a string holding the ID of the RBAC (role-based access control) Group to update. An ID looks like `rbac_group_012rppKaSVsmTo6NqRDXQXNF`, so the request line becomes:

```
POST /v1/organizations/rbac_groups/rbac_group_012rppKaSVsmTo6NqRDXQXNF
```

The new label travels separately, as `name` in the JSON body. Dmitri changes his helper to accept the ID and the new name as two arguments. It will work only in Claude Enterprise organizations, and not on groups provisioned by an identity provider (source type `"scim"`).